The team behind a travel-booking agent has just swapped `claude-fable-5-1` for `claude-fable-5-2`, and the lead wants a checklist before release. Migrating from Claude Fable 5.1 to Claude Fable 5.2 calls for five reviews after the ID change.

1. **History edits.** If their code builds the `messages` array, they test whether it changes earlier turns.
2. **Model switches.** Most models can't read Claude Fable 5.2's thinking blocks, so they check routers and fallbacks.
3. **Computer use.** Outside Amazon Bedrock, they replace the `computer_20251124` tool with `computer_toolset_20260801`.
4. **Advisor model.** With the advisor tool and Claude Fable 5.2 as executor, the advisor's `model` must be `claude-fable-5-2` or `claude-mythos-5-2`.
5. **Evals.** They rerun their evaluations with an effort sweep, meaning runs at several thinking-depth settings, starting at the default, `high`.

The first four items match the four changes that can break code written for Claude Fable 5.1.